A `bundle_domain_deleted` object has only two fields. The Claude Tag API (beta, Claude Enterprise organizations only) returns it after successfully deleting a domain entry, a Bundle rule that allowed or blocked Claude's requests to a host:

```json
{
  "type": "bundle_domain_deleted",
  "bundle_domain_id": "apr_01Tk7mWb4XcQ9dF2yLs8Vn3e"
}
```

`type` identifies the confirmation, and `bundle_domain_id` holds the removed entry's `apr_` ID. When the Anthropic Python SDK's result is stored as `deleted`, that ID is read as `deleted.bundle_domain_id`.